**Stop reason is `pause_turn`. Failure? Retry from scratch?**

Neither. On the Claude API, `pause_turn` tells you that the API paused a long-running turn, which can happen while Claude is working with the code execution tool. Claude continues the turn when you pass that response back, exactly as you received it, in a subsequent request.

The follow-up request also needs the sandbox Claude was using. Take the `id` from the paused response's `container` object and send it in the top-level `container` parameter. If you leave it out, the continuation runs in a brand-new container, and any files Claude produced earlier in the turn, such as a half-finished report or cleaned data, are lost.